To ensure that only the patient gets access to their own health data, no clinical record reaches Claude until the person has proven their identity and given explicit, revocable consent. The identity check runs through CLEAR and uses biometrics and a government ID, and none of that biometric or ID information is passed to Claude. These rules apply to every user of the HealthEx connector, which serves US users on Claude's Pro, Max, and Ultra plans.